**Where old secret values can linger after an upgrade**

Your database or secret manager may still hold values that you retired on a release of self-hosted Claude Managed Agents older than 0.20.0. Archiving on those releases could leave the secrets behind, and the remedy is deleting the archived vaults and credentials, on either side of the upgrade. Secrets still in use need attention too: releases before 0.20.0 could have exposed some, so work out which to replace as part of the move.